**Why follow-ups need no second mention**

After Claude has answered or started work in a thread, people can continue the conversation without typing `@Claude` again. For example, a person who tagged Claude about a failing deploy can reply in the same thread with a further question and Claude will receive it. This is how Claude Tag treats any thread it is already part of, and it holds unless the user has quieted that thread to stop unprompted replies.